**Q: No order tracking here, and our referral site has no cart either. How do I tell Claude Commerce Agents those systems don't exist?**

Turn off the matching `enable_*` switch. In the anthropics/commerce-agents repository, that is how you handle a system the business lacks entirely, such as no cart on a referral surface or no order tracking. Switching it off removes the system's tools, prompt lines and grounding rule on every path: the Messages API, the Agent SDK and Managed Agents.

Any flows that need the missing system should be parked under `skills/_staged/`, a flow being one of the agent's skills. The merchant config has the same switches for listing edits, inventory, pricing and campaigns.